Creating a plugin in a Claude Enterprise organization can be blocked by a concurrent upload of that name into that marketplace, or by a plugin that owns the name but is not listed by the Plugins API. Retrying with backoff is the first response, and a conflict lasting beyond a few minutes calls for a new manifest `name`. You can recognize this case on `POST /v1/organizations/plugins` by status `409` arriving without an `error_code`.